Bundles in Claude Tag bring tools to Claude in whichever Slack channels and workspaces they are attached to. A Bundle can also load plugins, and those plugins contribute components such as skills, hooks, and MCP servers to Claude's sessions. Managing a Bundle's plugins through the Claude Tag API, a beta for Claude Enterprise organizations only, exists so that Claude has the workflows of each team available in Slack.